**Who sees donor and client data we enter into Claude, and who is legally responsible?**

*My board asked two things: does Anthropic train on the donor and client data we type in, and does using Claude move compliance onto Anthropic?*

On Claude Team and Enterprise plans, donor, client and health data entered into your organization's account is not used for training by default. Inside your organization it is visible only to the staff it's shared with and to admins through limited routes. Owners and Admins can't browse conversations in the app, but the Primary Owner can run an organization-wide data export of all conversations.

Compliance doesn't transfer. Your organization remains responsible for following the laws that apply to its data; see Anthropic's Commercial Terms and Data Processing Addendum.